`period_to_date_spend` gives a member's spend so far in the current period on each row of the Claude API's beta List Effective Spend Limits endpoint, which serves Claude Enterprise organizations only. The value is a non-negative decimal string in the minor unit of `currency` (cents for USD). It may carry up to three decimal places, as in `"12050.5"`, since metered usage is not rounded to whole cents. When the spend reading is temporarily unavailable, the field reads `"0"`, so that value does not always mean the member spent nothing.